**`managedSourcesBehavior` set to `"merge"` and Claude Desktop's SSH allowlist**

`managedSourcesBehavior` affects how managed sources are combined. When the highest-ranked managed source sets it to `"merge"`, Claude Desktop combines the server-managed `sshHostAllowlist`, the list of hosts permitted for SSH sessions, with the list on the computer.

```json
{
  "managedSourcesBehavior": "merge"
}
```

As a result, Desktop can allow a host that appears in only one of the two lists, instead of requiring a match in each. Give every managed source the same list when you use this value.